**Empty `data` list: a checklist for EFS platforms**

An empty `data` list, like a 404 error, can answer a request for the newest Enterprise Frontier Safeguards (EFS) eligibility list version. Check that:

- the credential isn't from your internal organization
- your organization is approved to offer EFS
- your organization accepted the EFS terms

The download needs both the approval and the terms. Ask your Anthropic account team if the error persists or the list is empty. The 404 is expected when your customers apply to Anthropic directly.